The web fetch tool, which lets Claude retrieve webpages and PDFs, is stable on four platforms: the Claude API, Claude Platform on AWS, Claude Models on Google Cloud (Anthropic managed), and Microsoft Foundry. It is offered on them with and without dynamic filtering (code-based filtering of fetched content), except that Microsoft Foundry deployments hosted on Azure support only the basic `web_fetch_20250910`. For Claude Mythos Preview, web fetch is available on the Claude API and Microsoft Foundry.